For related party adjustments to EBITDA, the datapack-builder skill in Anthropic's investment-banking plugin (financial-services repository) says to normalize above-market related party expenses, giving rent and management fees as examples. Those expenses are adjusted to market rates with supporting documentation, and the market rate comparison is itself documented. Personal expenses that have been run through the business are removed.